**A redraw shortcut that cleared the screen or the conversation**

If a keypress meant to refresh Claude Code wiped something instead, check your version. On releases earlier than v2.1.238, a double press of `Ctrl+L` inside two seconds triggered `/clear` and so began a new conversation. From v2.1.260 up to, but not including, v2.1.280, fullscreen rendering (the CLI's research-preview display mode) cleared the screen on `Ctrl+L`, or on `Cmd+K` when the terminal let that key through. Current behavior is a redraw that preserves the conversation and typed input.